# Checklist: before a script starts changing Claude Tag Bundles

Work through these items before automating changes with the Claude Tag API. The API is a beta for Claude Enterprise organizations only, and requests send `anthropic-beta: experimental-claude-tag-2026-10-21`. A Bundle has repositories, plugins, credentials and domain entries.

- [ ] **The key is the right kind.** The `x-api-key` header needs an Enterprise Admin API key that belongs to the organization as a whole. Anything else can produce a `403` with `organization_level_scoped_api_key_required`. Request the key from your primary owner.

- [ ] **The key's scopes match the work.** Reads require `read:claude_tag`, and changes require `write:claude_tag`. A key without the scope that an endpoint requires gets a `403` with `api_key_scope_missing`, so switch to a key that has it.

- [ ] **The organization may make changes.** A `403` with `claude_tag_writes_not_enabled` means that your organization can only read through this API. Your Anthropic account team can tell you what it is able to change.

- [ ] **The organization can run Claude's sessions in the cloud.** If it isn't enabled for that, you get a `403` with `remote_sessions_not_enabled`. Adding repositories or plugins is then unavailable, and so is adding or updating credentials or domain entries. Take this one to the account team as well.

- [ ] **You know where the organization stores data.** One that stores data outside the US receives `503` on those same operations: each added repository or plugin, and each added or updated credential or domain entry. When such a `503` doesn't clear, have the script stop retrying, and ask the account team about data location.

The last two items affect identical operations but surface differently, one as a `403` with a code and the other as a lasting `503`.